Which endpoint a workload calls determines how it authenticates to Claude. When requests go to a cloud platform's own endpoint, the credentials come from that platform; Google Cloud credentials are what Claude Models on Google Cloud (Anthropic managed) uses, to take one case. When requests go straight to the Claude API, the workload can trade a JWT from its identity provider for an Anthropic access token. That direct case is the one covered by the setup steps for Workload Identity Federation.